The IT administrator at an aquarium wants every Claude project labeled by exhibit team, but many belong to curators who keep them private, and claude.ai won't let her touch their labels.

In claude.ai, only people who can edit a project can set its project tags. An Admin API key with the project tag scopes reaches further: it reads and sets tags on projects across its organization, private projects included, except projects that return a `404` error. Her script can call Update Project Tags for each one:

```
POST https://api.anthropic.com/v1/organizations/apps/projects/{claude_project_id}/tags
```

Limiting the key to `write:project_tags` doesn't hide existing tags from it. Each request that sets or removes tags returns all of the project's tags, so a write-only key still sees them. These Claude Admin API endpoints are in beta, with the beta header `ce-project-tags-2026-10-09`.